A developer at a small bicycle shop has been asked to build a chatbot that helps customers find parts, and nothing exists yet. The command for that situation is `/scaffold-commerce-agent`, part of the commerce-builder Claude Code plugin in the GitHub repository anthropics/commerce-agents. It interviews her about her stack, plays the plan back, and then scaffolds a shopping agent, a merchant agent, or both on the repository's reference packages. She installs the plugin like this:

```bash
claude plugin marketplace add anthropics/commerce-agents     # or the path of a local clone
claude plugin install commerce-builder@claude-commerce-agents
```

The command is meant for a shopping or merchant agent, assistant, or chatbot that is being started. If the shop already ran one, the right command would be `/review-commerce-agent`, which maps an existing agent and compares it with the reference.